**I've run on-call rotations for years, and my current team uses Opsgenie. What does the Engineering plugin in anthropics/knowledge-work-plugins offer for paging and incident tooling?**

PagerDuty is the MCP server, or connector, that the plugin includes for its Incident management category. Opsgenie is named as another option in the plugin's CONNECTORS.md, next to Incident.io and FireHydrant. The plugin's files write the category as `~~incident management`, a placeholder for the tool the user connects, so an Opsgenie MCP server can take that role. The Engineering plugin also has an `/incident` command, which runs an incident response workflow covering triage, communication, mitigation and the postmortem. Like the plugin's other commands, it works standalone as well as with MCP connectors.